**The Plugins page in Claude Desktop on 3P**

The **Plugins** page is where users of Claude Desktop on third-party (3P) install or upload plugins, as long as an administrator hasn't restricted it. A plugin is a bundle that can contain several kinds of component: skills, hooks, slash commands, sub-agents, and MCP servers. A single install or upload on this page can therefore bring more than one of these components into the app.